List Project Tag Keys is a beta endpoint in the Apps section of the Claude API's organization reference. It lists the organization's tag keys and orders them newest first. A tag key has its own list of values, which other Apps endpoints read and extend. The request uses the GET method, and its path contains no ID placeholder.

```
GET /v1/organizations/apps/project_tag_keys
```